The `created_at.*` and `updated_at.*` filters of the Claude Platform Compliance API take timestamps, which should be sent in RFC 3339 format with an explicit UTC offset. Both `2024-03-01T00:00:00Z` and `2024-03-01T00:00:00+00:00` meet that rule. The local session list, which covers sessions that run on users' machines, rejects a timestamp lacking an offset with a 400 `invalid_request_error`:

```text
created_at.gte: Input should have timezone info
```

Adding the offset to the timestamp corrects the value.